A non-deterministic judge is a grader that does not reliably give the same verdict on the same output. In an audit of an eval, meaning a review of the test cases, harness and grading used to compare models or prompts on the Claude Platform, it is classed among the high-severity flaws. The reason is that it is likely to make the eval's numbers actively misleading. An audit report leads with it, alongside findings like reachable ground truth, and covers issues that merely add noise or limit generality afterwards.